The docx skill in Anthropic's anthropics/skills repository, which Claude uses to create, edit and read Word documents, lists four dependencies. They are the `docx` npm package, `pandoc`, LibreOffice (run as `soffice`) and `pdftoppm` from Poppler. The `docx` package comes preinstalled, and the skill says to install it only if `require('docx')` fails.